**Decision guide: which Claude migration guide matches your target model**

Start from the model that your Claude API application will run on after the change. Anthropic's migration guides are named for that destination model, and each one addresses developers who are arriving from previous Claude versions. "Migrating" here means moving an existing application from an earlier Claude model to one of the latest ones.

| Destination model | Guide to open | Shared with another model? |
|---|---|---|
| Claude Fable 5.2 | Claude Fable 5.2 and Claude Mythos 5.2 migration guide | Yes, with Claude Mythos 5.2 |
| Claude Mythos 5.2 | Claude Fable 5.2 and Claude Mythos 5.2 migration guide | Yes, with Claude Fable 5.2 |
| Claude Opus 5.6 | Claude Opus 5.6 migration guide | No |
| Claude Sonnet 5.6 | Claude Sonnet 5.6 migration guide | No |
| Claude Haiku 5.5 | Claude Haiku 5.5 migration guide | No |

Choosing between Claude Fable 5.2 and Claude Mythos 5.2 does not change your reading, because one combined guide in the Claude Platform documentation serves both models.

Choosing among the other three models does change it. Claude Opus 5.6, Claude Sonnet 5.6 and Claude Haiku 5.5 each have a dedicated guide, so a developer who plans for Claude Sonnet 5.6 and later switches to Claude Opus 5.6 also switches guides. Pay attention to the version numbers: the Opus and Sonnet guides are for version 5.6, while the Haiku guide is for version 5.5.

If the destination is still undecided, the Models overview in the Claude Platform documentation offers performance comparisons that you can review before picking a row in the table.